A user working with the hillclimb lite report may ask for a chart, a dashboard or the diff displayed on the page. A custom page can supply the requested view, and it links back to the builder's main report for the remaining content. The extra page replaces nothing: both the deliverable and the page used for grading sign-off in `build-eval` stay the report builder's `report.html`.